**The `lockEditorGroups` setting of the Claude Code VS Code extension**

`lockEditorGroups` (full name `claudeCode.lockEditorGroups`) controls whether the Claude Code VS Code extension locks new editor groups. When a conversation's tab opens in a new editor group, the extension locks that group, so files you open go to another group. Turning the setting off stops the extension from locking new groups. It does not release existing locks: a group that is already locked stays locked until you unlock it.